Two Sonnet versions, one Opus, and one Haiku: Claude Sonnet 5.6, Claude Sonnet 5.5, Claude Opus 5.5, and Claude Haiku 5.5 form the smaller of two Microsoft Foundry model sets for preserved thinking, which controls whether reasoning sent back in thinking blocks remains usable. The larger set has nine models and belongs to the hosting on Anthropic. The set of four, offered in the Messages API, belongs to Microsoft Foundry (hosted on Azure).